Elevator technicians complain about a fault-history agent on two counts. It pulls service logs for a whole building with nothing on screen, so they assume it froze. They also remember short comments between lookups, which vanished when the team moved the agent to `claude-opus-5-5`.

Both complaints are signs that the app should use progress updates: an interface that goes quiet during long runs of tool calls, and notes between tool calls that stopped showing as text after a switch of models. A progress update is a brief note on what Claude found and what it does next. It arrives in its own thinking block, which is empty by default.

The fix on the Messages API is to set `thinking.display` to `"updates"`, send the `thinking-display-updates-2026-08-18` beta on each request (the setting is in beta), and show thinking blocks that have text as a status line.